Putting a single new trademark, patent, copyright, design or domain into the IP register takes ten answers in Anthropic's ip-legal plugin (claude-for-legal repository). After the asset type, Claude asks for the jurisdiction, the mark or title, and the record owner. It then collects key dates (filing, registration, grant, priority and expiration, depending on type), numbers, and classes or claims count. The last three questions cover any docket ID in the IP management system, any outside counsel or foreign associate, and the business owner. This interview is the portfolio skill's Mode 3:

```
/ip-legal:portfolio --add
```